A purchasing manager has dealt with one lot of overly hard bar stock. What worries him is the next lot, and he asks where in the customer's problem report that concern gets answered.

It goes in D7 (Prevent recurrence) of the 8D, the eight-discipline report format. In the root-cause-capa skill of Anthropic's Claude for Manufacturing plugin, D7 is the system-level change that ensures the class of problem cannot return. The skill's reference separates it from D5 (Chosen corrective actions): D5 fixes this problem, and D7 stops the class of problem.

Its examples of D7 changes are incoming hardness verification on that material, a controlled-print process, and a calibration alarm that actually fires. Writing D7 depends on having a root cause that says what to change, which is why the skill tells Claude to push past symptoms.